**Before I write my parser, could you show me a real-looking event from the Managed Agents session stream? I like seeing actual JSON.**

Here is the sample 200 response event for the beta Stream Events endpoint (`GET /v1/sessions/{session_id}/events/stream`). It is a user message in which someone asks about an order:

```json
{
  "id": "sevt_011CZkZGPp1iBcp4kaQSihUm",
  "content": [
    {
      "text": "Where is my order #1234?",
      "type": "text"
    }
  ],
  "type": "user.message",
  "processed_at": "2026-03-15T10:00:00Z"
}
```

The endpoint delivers events like this one as server-sent events. A user message is only one of many kinds that can arrive; the stream also carries interrupts, tool confirmations, thread status changes, usage snapshots and workflow run events, among others, so your parser should expect other shapes as well.